**I'm new to this and the Zoom RTMS audio settings are all bare numbers. Can you show me a sample config and tell me what each number means?**

The partner-built Zoom plugin for Claude, in anthropics/knowledge-work-plugins, gives this example in its RTMS media-types reference:

```javascript
const audioParams = {
  content_type: 1,  // MEDIA_CONTENT_TYPE_RTP
  sample_rate: 1,   // 16kHz
  channel: 1,       // Mono
  codec: 1,         // L16 (PCM)
  data_opt: 1,      // Mixed stream (all participants)
  send_rate: 20     // 20ms intervals
};
```

Each `1` is a code whose meaning depends on its field. For `content_type` it means MEDIA_CONTENT_TYPE_RTP, for `sample_rate` 16kHz, for `channel` mono, and for `codec` L16, which is PCM. A `data_opt` of 1 asks for one mixed stream of all participants. The `send_rate` of 20 sets 20ms intervals, the recommended rate.